System boundaries, such as user input and external APIs, are the only places where a prompt against overly defensive code lets Claude Fable 5 validate. Inside those boundaries the model is told to rely on internal code and framework guarantees. The relevant lines belong to a longer prompt that limits scope at higher effort:

```text
Don't add error handling, fallbacks, or validation for scenarios that cannot happen. Trust internal code and framework guarantees. Only validate at system boundaries (user input, external APIs). Don't use feature flags or backwards-compatibility shims when you can just change the code.
```